`BetaManagedAgentsWebFetchURLSourceShorthand` is the string form of a `url_sources` value in the Claude Managed Agents beta API, where URL sources determine which URLs the `web_fetch` tool may fetch. It has two possible values and applies to a value that has no field other than its type. The string "all" means {"type": "all"}, and the string "none" means {"type": "none"}.

```json
"all"
"none"
```